Most conversations in a home-energy advice app are plain questions about insulation, and only a few reach the slow heat-loss simulation. To keep requests lean, the developer plans to declare Claude's means of waiting only on the turn when a simulation starts.

That plan has a cost. The simulation uses async tools on the Claude Messages API (Claude Opus 4.8 and newer models), where a call is first answered with `status: "running"` and Claude can pause through the wait tool. Adding the wait tool's entry partway through a conversation changes `tools`, which invalidates the prompt cache and can affect earlier thinking blocks.

The fix is to include the entry on the first request of every conversation and keep it on each later request that sends `tools`:

```json
{ "type": "wait_20261101", "name": "wait", "max_wait_seconds": 600 }
```

The application must then be ready to answer `wait` calls from the first response onward.